A CMEK key, meaning the AWS KMS key you supply for customer-managed encryption keys on Claude Platform on AWS, protects data in the workspace it is attached to. Deleting that key has a lasting cost: Anthropic can't recover the data the key protects. An attached key also can't be replaced, so attaching a different one to the workspace is not an option.